# How Dolly Structures Its Claude Workflow on AWS

Dolly provides UK teachers with grading, lesson content and progress reports built on Claude. Its engineering approach, as described in Anthropic's case study by co-founder and CTO Owen Morgan, can be laid out as five practices.

1. **Split complex tasks into steps.** Dolly uses multi-stage prompting, in which a large task is divided and each part goes to its own prompt. Morgan explained: "We break complex tasks into focused steps, each handled by a separate Claude prompt. This improves output quality and makes our system easier to maintain."

2. **Orchestrate the steps.** A custom Amazon Web Services (AWS) Step Functions workflow, built by Dolly, manages the stages.

3. **Run inference through Amazon Bedrock.** Morgan gave two reasons for this route. It keeps Dolly in control of data sovereignty, and it suits the deployment and monitoring processes that Dolly already had. Such control was non-negotiable for schools that handle sensitive student data.

4. **Give the grading prompt its full context.** A single prompt can carry full essays, curriculum standards and a student's historical performance. Morgan said that Claude's large context window allows this without loss of focus on the grading task, and that it was crucial to Dolly's choice of Claude. The case study does not name the model version.

5. **Research before generating.** Claude-powered agents investigate a topic first, then generate the assignment, and provide sources for verification.

On the platform built this way, teachers create differentiated materials for various ability levels in minutes instead of hours, and the system maintains real-time student reports based on AI-analyzed performance data.